**`listen_addr: ":8080"` and the handshake inside it**

`listen_addr: ":8080"` opens the proxy's port in a Docker Compose deployment of MCP tunnels on Claude Platform (research preview). The port speaks plain WebSocket. TLS is negotiated one layer in: the inner TLS handshake runs inside the WebSocket stream using the server certificate, and Anthropic verifies it against the CA registered in the Claude Console. The certificate's Subject Alternative Name (SAN) must include `*.<tunnel-domain>`, where `<tunnel-domain>` is a value like `abcd1234.tunnel.anthropic.com`.